Brides and grooms using a catering-quantity calculator should see only the final figure, while the Ruby developer behind it wants Claude's working handled separately for debugging.

The Anthropic Ruby SDK already keeps the two apart. With thinking active, the model's reasoning arrives in content blocks of type `:thinking`, read with `block.thinking`, and the answer arrives in blocks of type `:text`, read with `block.text`. A `case` on the type routes each one:

```ruby
message = client.messages.create(
  model: :"claude-opus-5-6",
  max_tokens: 16000,
  thinking: { type: "adaptive" },
  messages: [{ role: "user", content: "85 guests, 6 canapes each: how many trays of 24?" }]
)

message.content.each do |block|
  case block.type
  when :thinking then puts "Thinking: #{block.thinking}"
  when :text then puts "Response: #{block.text}"
  end
end
```

The types are Symbols, not strings. Claude Opus 5.6 always thinks, so the `thinking:` line could also be omitted.